The Kiteworks MCP Server has its documentation at https://developer.kiteworks.com/mcp-landing-page.htm. This address is linked from the plugin's listing in the Claude marketplace. The server itself lets Large Language Model (LLM) applications interact with a Kiteworks instance through the Model Context Protocol (MCP), covering file, folder, and search operations.